**`nbf`: 15 seconds ahead of `iat`**

`nbf` appears in agent tokens once self-hosted Claude Managed Agents is upgraded from 0.17.0 or earlier, and its value is 15 seconds before `iat`. Two rules follow for a service that verifies those tokens. Any limit on a token's lifetime should be measured from `iat`. The service also shouldn't make `nbf` mandatory as long as a rollback is possible, since the old release doesn't send the claim.